Claude Code, according to RAINN CTO William Bondurant, lets the Rape, Abuse & Incest National Network scale its technology rapidly while staying cost efficient. He said this matters because each new channel, such as Signal or WhatsApp, brings in more contacts, and RAINN must then scale its staffing of support specialists, the trained professionals who staff the National Sexual Assault Hotline. Solutions like Claude Code help ensure those contact agents can grow as RAINN's reach expands.